Five hours a week and no marketing staff are the constraints in one of Claude Academy's nonprofit examples. An operations lead works under those limits and still has to plan her or his organization's year-end campaign, using Claude to do it. Nonprofit staff in a similar position can find the example under the title "Plan a year-end campaign with Claude".